Lucía quit Claude Desktop on Tuesday evening with a test migration running on a remote server. When she reopened the session on Wednesday, after an app update, the work had been cut off. The week before, the same routine had picked up without a break.

Both outcomes are normal for an SSH remote session. When a user reopens the session after a quit, Claude Desktop, unless it refuses to start the session, either rejoins or replaces the Claude Code engine on the host. If it rejoins, a running turn (Claude's work until it finishes responding) goes on. If it can't rejoin, for example after some app updates or a managed configuration change, it ends the engine and starts a fresh one from the transcript on the host. A finished turn is then shown in full, and a running turn is cut short.